**Q: Designing my users table. With Claude login I get an email and name on every sign-in automatically, right? And is there a password to hash?**

No on both counts. With signing in with Claude (beta), your app receives a signed ID token that carries only the details the user approved on Claude's approval page. The request covers an identifier for the user's account. The email address and name are included only if your app requested them, so ask for them if your table needs them. As for passwords, there is nothing to hash or store: the user signs in to Claude itself, and their Claude credentials never reach your app.